A stored value that vanishes after a Claude API call from Rust may have been cleared by a `null`, because sending `null` frequently has that effect. In Anthropic's Rust SDK, currently in beta, one source of such a `null` is an `Option` holding `None` passed to a nullable field's setter. Leaving the field out is the job of `.or_unset()`. The method that sends `null` for `None` is `.or_null()`, and both require importing `anthropic::OptionExt`.